**Troubleshooting: two errors in Claude API TypeScript programs**

*Symptom: the API returns a 400 saying `role 'system' is not supported on this model`.*

The request put a `{ role: "system", ... }` entry inside `messages`. That is a mid-conversation system message, an operator instruction added partway through a conversation, and only some models accept it. This error means that the chosen model is not one of them. A missing beta header is not the cause, because the feature needs none and runs on the regular `client.messages.create`. Sending such messages requires a model that supports them.

On a supporting model, placement rules also apply. The system message can never be `messages[0]`. The entry before it must be a user message, or an `assistant` message that ends in server-tool use. It must also either close the array or have an `assistant` turn right after it. This ordering is valid:

```typescript
messages: [
  ...history,
  { role: "user", content: userMessage },
  { role: "system", content: "Terse mode enabled - keep responses under 40 words." },
],
```

*Symptom: the program stops with `ReferenceError: __dirname is not defined`.*

The error appears at runtime when an ES module (ESM) reads a local file, for instance an image to send to Claude, using `__dirname`. That variable and `__filename` are both undefined in ES modules, so `path.join(__dirname, ...)` has no place in an ESM `.ts` file. The fix depends on what the path is relative to:

```typescript
// relative to the current working directory
fs.readFileSync("./sample.png");

// relative to the script: derive its directory
const here = path.dirname(fileURLToPath(import.meta.url));
```